The `unit-economics` skill in Anthropic's private-equity plugin (anthropics/financial-services) ends with three deliverables. The first is an Excel workbook containing the annual recurring revenue (ARR) bridge, the cohort matrix and a unit economics dashboard. The second is a summary slide with key metrics and benchmarks. The third is a list of red flags and areas for further diligence on the private equity target.